A school district's IT group runs two agents. One edits bus routes, and the transport manager wants to sign off on each action. The other reformats throwaway test data, and nobody wants to be interrupted by it. Neither group wants case-by-case judgment.

Claude Managed Agents (beta) has two fixed permission policies, the settings that control when an enabled tool runs, and they are exact opposites. Under `always_ask`, every tool call waits for your approval, which suits the bus-route agent. Under `always_allow`, tool calls run with no check at all, which suits the test-data agent.

The value goes in a toolset entry of the agent's `tools` array, as `"default_config": {"permission_policy": {"type": "always_ask"}}` or the same shape with `always_allow`. On an MCP server's tools, reserve `always_allow` for a server you trust.